**Q: I remember reading that BrainLogic's engineers were surprised by how well Claude Haiku reasoned in Zapia, given that it's a small model. Did they really say that?**

Yes. In Anthropic's case study on Zapia, BrainLogic's AI assistant for Latin American consumers, Head of Engineering Juan Olloniego said: "The reasoning is high quality for Haiku. We didn't expect smaller models to perform so close to the larger ones." The case study describes Claude Haiku as the smallest and fastest model in the Claude family and says the team was impressed by its performance. Zapia used Claude Haiku to handle most of its traffic.